# Worked example: three Claude Code setups and the variables behind server review

Claude Code's auto mode lets a classifier approve or block actions. With server-side classifier review, Claude Code stops sending separate classifier requests for those actions and asks the server to check them inside the session's model requests, after which the server's verdicts decide. Three developers, all connected directly to the Anthropic API on a date before February 16, 2027, want to know whether their sessions use it.

**Priya runs v2.1.281, and her session doesn't have server review yet.** She opts in:

```bash
export CLAUDE_CODE_AUTO_MODE_SERVER=1
claude --permission-mode auto
```

The variable turns review on. Her version is exactly the minimum, since a direct connection requires v2.1.281 or later for `CLAUDE_CODE_AUTO_MODE_SERVER`.

**Marco runs v2.1.282 with telemetry turned off.** His sessions don't fetch feature flags. From v2.1.282, that condition makes a direct-connection session ask the server by default, whether it is interactive, a `-p` run, or another kind. He has nothing to set.

**Lena has this line in her shell profile:**

```bash
export CLAUDE_CODE_DISABLE_EXPERIMENTAL_BETAS=1
```

She has never set `CLAUDE_CODE_AUTO_MODE_SERVER`. Before February 16, 2027, that combination makes Claude Code stop asking the server, with exceptions covered in the documentation on disabling pre-release capabilities. Copying Priya's line doesn't help her: on a direct connection, `CLAUDE_CODE_AUTO_MODE_SERVER=1` does not enable review in a session where `CLAUDE_CODE_DISABLE_EXPERIMENTAL_BETAS=1` is keeping it off. The line she has to revisit is the one in her profile.